Two checks come before connecting a Google Cloud workload to the Claude API through Workload Identity Federation (WIF), one on each side. For the Anthropic organization, confirm that you are allowed to create three kinds of resources in the Claude Console: federation rules, federation issuers, and service accounts. In Google Cloud, look at the identity attached to the workload. If it is the Compute Engine default service account, replace it, because WIF calls for a user-managed Google service account.